**`items.paused_reason.error` in `anthropic_beta_deployments`**

`items.paused_reason.error` is one of the two nested attributes of `paused_reason`, the block that explains why a deployment is paused, in the Anthropic Terraform provider's `anthropic_beta_deployments` data source (public beta). It contains one read-only attribute, again named `error`, which holds the failed run's error. The specific error type is therefore one level further down, under `items.paused_reason.error.error`.

```
items.paused_reason
  error
    error   (the failed run's error)
```